After each agent run on a bike-rental kiosk codebase, someone runs the project linter by hand and types the output back in. The team wants the agent to ask for a lint check itself.

A custom tool in Claude Managed Agents (beta header `managed-agents-2026-04-01`) covers this. It is a tool that the developer defines and runs. Over raw HTTP it is one object in the `tools` array of `POST /v1/agents`, holding `"type": "custom"`, a `name`, a `description`, a JSON Schema under `input_schema`, and a `permission_policy` of its own:

```json
{
  "type": "custom",
  "name": "run_linter",
  "description": "Run the project linter on a file",
  "input_schema": {
    "type": "object",
    "properties": {
      "file_path": { "type": "string", "description": "Path to lint" }
    },
    "required": ["file_path"]
  },
  "permission_policy": { "type": "auto" }
}
```

When the agent calls `run_linter` and the call is allowed, the team's code runs the linter and returns a `user.custom_tool_result` event. Under `auto`, a call can pause for approval. If nobody is watching, answer `deny`; never answer `allow` to every paused call.